An employment attorney has two worries about a harassment inquiry. She might write up findings before an important source has been dealt with, and a later revision might alter her draft without her noticing.

The investigation-memo skill in the `employment-legal` plugin, part of Anthropic's claude-for-legal repository, has an instruction for each case. When the memo is being drafted for the first time, the skill tells Claude to warn if high-priority sources are still open on the checklist. When a memo already exists and is being updated, it tells Claude to show what changed before rewriting.

Suppose she runs `/employment-legal:investigation-memo [matter name]` while a high-priority source remains open: the instructions call for a warning. If she adds new data afterward and runs the command again, they call for the changes to be shown first and the rewrite to follow.